With no file open in VS Code, the top right of the editor may lack the icon you expect from the Claude Code extension. Opening a file is one fix, since the editor shows that icon while a file is open. The Activity Bar on the left is the other place to look. The icon in both spots is the extension's Claude icon.